A paralegal has time to chase one item this afternoon. Two are open: a counterparty's consent and a certificate of good standing. Closing cannot happen without either, so they look equally urgent.

The critical path analysis in the closing-checklist skill, from Anthropic's claude-for-legal corporate-legal plugin, separates them. Its starting point is that "Not all blocking items are equal." A blocking item is one that stands in the way of closing. A critical path item is one that pushes the close date if it slips.

The skill uses this very pair as its example. A consent that takes 30 days to get is critical path. A good-standing certificate that takes 2 days is not, even though both are blocking. What distinguishes them is how long each takes to complete. If the paralegal's two items have those lead times, the consent is the one that threatens the date.